**What's a "transparent" proxy, and how is it different from the regular kind? It keeps coming up while I lock down networking for my Agent SDK app.**

The difference is whether the client has to cooperate. A regular proxy needs the client to connect to it explicitly and speak HTTP CONNECT or SOCKS. A transparent proxy intercepts traffic at the network level, so the client needs no configuration at all, and it can handle raw TCP connections that have been redirected to it. Squid and mitmproxy in transparent mode are examples.

In Claude Code and Agent SDK deployments, this matters for tools that ignore `HTTP_PROXY`/`HTTPS_PROXY`: iptables can redirect their outbound traffic to a transparent proxy. Modifying HTTPS still requires TLS termination and a trusted CA certificate.